An engineer on a language-tutoring app runs a local script that lists the workspaces in his Anthropic organization. It worked in the morning, and after lunch every call returns a 401.

His script uses an interactive `org:admin` OAuth token for the Admin API, obtained by logging in with the `ant` CLI under a profile named `admin`. These tokens are short-lived, so the fix for a 401 is to run the export again:

```bash
export ANTHROPIC_AUTH_TOKEN=$(ant auth print-credentials --profile admin --access-token)
```

The command puts the profile's access token in `ANTHROPIC_AUTH_TOKEN`, which the default SDK client and the CLI read automatically and send as `authorization: Bearer`. He leaves `ANTHROPIC_API_KEY` unset in that shell, since the SDK and CLI use the API key when both variables are set. `ANTHROPIC_BASE_URL` also stays unset, so that no proxy or gateway named there gets the admin token.